**Q: I'm tired of translating Claude Code's Anthropic Messages requests into something our cloud provider accepts. Is there a way to skip that work in the gateway?**

Yes, provided your upstream is Amazon Bedrock or Google Cloud's Agent Platform (formerly Vertex AI). Have the gateway expose that provider's own API format to Claude Code clients instead of the Anthropic Messages format. For Bedrock that is the InvokeModel format, which developers select with `CLAUDE_CODE_USE_BEDROCK=1` and `ANTHROPIC_BEDROCK_BASE_URL`. For Agent Platform it is the rawPredict format, selected with `CLAUDE_CODE_USE_VERTEX=1` and `ANTHROPIC_VERTEX_BASE_URL`. In those formats Claude Code sends only the capabilities that those providers accept, so the gateway no longer needs to bridge between two formats.